ZDR, short for zero data retention, is something prompt caching on Claude Platform is eligible for, subject to restrictions that apply to Covered Models. With this feature, prompts and Claude's outputs are not stored. What is kept are KV cache representations and cryptographic hashes, which are held in memory for the cache TTL (the entry's lifetime) and promptly deleted after it expires.